Teams that want a reviewer of their own design in Claude Code aren't limited to the bundled `/code-review` command, whose instructions are built in and have no `SKILL.md` file to edit. Claude Code lets you build the reviewer yourself, in one of two forms. One form is a subagent written to act as the reviewer, and the other is a skill written to perform the review.